Each quarter, a portfolio manager spends days turning positions, performance and research into material his clients can read, leaving less time to think about investments. Anthropic's guide "Claude for the financial industry" says that in wealth and asset management Claude handles the document production so the portfolio manager can spend time on judgment calls.

Anthropic says this can enable higher AUM (assets under management) per advisor, reduced reporting time and lower recon (reconciliation) error rates. It lists four illustrative, non-exhaustive use cases: portfolio reporting and investment committee memos; LBO (leveraged buyout) model build and review; performance decks; and month-end close and reconciliation support. For his quarterly crunch, the closest matches are portfolio reporting and performance decks, while his operations colleagues might look at month-end close support.